**Preferring a browser tab to a terminal**

The session viewer from the Claude Console can be served by the `ant` CLI on your own machine, at `127.0.0.1`, where no other machine can reach it. It lets you send messages to a Claude Managed Agents session, interrupt the agent, and answer tool approval requests. The option that does this is `--web` on `ant beta:sessions connect` (CLI 1.32.0 or later). It prints the URL and opens the browser unless `--no-browser` is given, and pressing Ctrl+C ends the server.

```bash
ant beta:sessions connect sesn_011CZkZAtmR3yMPDzynEDxu7 --web
```